**Q: I keep hearing about MCP. Does the Claude Academy course for Vertex AI only explain the idea, or does it cover building things like tools and clients?**

MCP stands for Model Context Protocol, and "Claude with Google Cloud's Vertex AI" devotes a module to it that goes past the introduction. After "Introducing MCP", the lessons are "MCP clients", "Project setup", "Defining tools with MCP", "The server inspector" and "Implementing a client". Resources get two lessons, "Defining resources" and "Accessing resources". Prompts also get two, "Defining prompts" and "Prompts in the client". The module finishes with "MCP review" and a quiz on Model Context Protocol.